# Decision guide: what a Claude Code mod draws, and where

Adding an interface to a Claude Code mod involves two choices: the element that produces the visual, and the place where it appears.

## Pick a picture element

| You want to show | Element | Drawn in |
|---|---|---|
| A PNG or raw pixels | `Image` | The terminal and the Desktop app |
| A grid of colored character cells, such as a heat map | `Raster` | The terminal |
| An SVG document | `Svg` | The Desktop app and the VS Code extension |

For animation or pointer input, choose `Client`. A `Client` is a region of the interface that a second file in your mod draws.

`Image` carries a condition in the terminal. It appears as a picture only in supported terminal emulators, and elsewhere the user reads its dimmed `alt` text.

## Pick a place

A mod draws directly in some places:

* **Pane:** a sidebar next to the transcript in a wide fullscreen terminal, or a framed region above the prompt otherwise.
* **Band:** a second place where a mod can put its elements.
* **Claude Code's own rows:** these let a mod change something that Claude Code already draws, such as the spinner.

In other cases the mod calls Claude Code, which shows something on its behalf:

* **Toast, status line or log line:** choose one of these to show the user something without starting a turn.
* **Question dialog:** choose this to hold a tool call until the user makes a decision.

A mod that asks for approval before a deployment command runs would use the question dialog, and one that shows an animated board with pointer input would put a `Client` in a pane.